Each Monday, Yuki, who looks after a nonprofit's website, sets a phone alarm to remind herself to open Claude Code and ask it to check for outdated dependencies. She also wishes something would happen automatically when activity occurs on the GitHub repository.

Claude Code cloud scheduled tasks cover both wishes. They automate work in three ways: on a schedule, via API call, or in response to GitHub events. Yuki's Monday check fits the schedule option, and her repository activity fits the GitHub event trigger. If the nonprofit's other systems ever need to kick off work, the API call option handles that.

Each scheduled or triggered run executes as a cloud session, a Claude Code session on cloud infrastructure, so her laptop doesn't need to be open. Because they are cloud sessions, the runs share rate limits with the rest of her Claude and Claude Code usage.